Before an application starts answering slow calls with `status: "running"` on the Claude Messages API, its developer might check two places in the request. The headers need nothing specific to the feature, since it has no dedicated beta header. The `tools` array does need an entry, so that Claude has something to call while it awaits a result. That entry is the wait tool, which async tools require:

```json
"tools": [
  { "type": "wait_20261101", "name": "wait" }
]
```

The application's own tools are listed in the same array.